A marketing agency generates hundreds of long product descriptions in bursts from short prompts. Its developer, Oskar, worries less about what he sends to the Claude API than about how much text comes back each minute, and whether that volume nears what the account allows.

The chart he needs is "Rate Limit Use - Output Tokens", in the rate limit use section of the Claude Console Usage page at platform.claude.com/usage. It displays the hourly maximum number of output tokens per minute (OTPM) alongside the current OTPM rate limit. Since it shows each hour's highest per-minute figure, a short burst remains visible. The section reports per model, so Oskar selects his model with the dropdown in its upper left corner and compares the peaks with the limit. The Developer, Billing, and Admin roles can see the page.